Sharing one Claude prompt cache entry among many users requires the system prompt to be byte-identical for all of them. If a Claude API application finds that users never read each other's cached prefix, check how `system` is built. A user or session ID inserted into it, for example through a Python f-string, makes the prefix per-user. Optional sections appended with code like `if flag: system += ...` split traffic too, with as many different prefixes as there are flag combinations in use.